Qualification and calculation are the two sides of the R&D tax credit that have a dedicated tool in one Claude marketplace plugin. The tool named for calculating the credit is `calculate_rd_tax_credit`, and the one named for the qualification check is `check_rd_credit_qualification`. This pair belongs to the Gusto plugin, which connects Claude to a user's Gusto account for querying and analyzing payroll and people data.